Tomás runs cloud operations for a logistics firm. A colleague asked him to pull the change history of an agent's saved notes, and all he has in his terminal are AWS keys. He had begun sketching a script to compute request signatures by hand.

The documented curl call hands that work to curl itself. List Memory Versions on Amazon Bedrock, the beta Claude API endpoint that lists changes in a memory store, is shown authenticating with AWS Signature Version 4 (SigV4) through two curl options:

```bash
--aws-sigv4 "aws:amz:$AWS_REGION:bedrock" \
--user "$AWS_ACCESS_KEY_ID:$AWS_SECRET_ACCESS_KEY"
```

The `--aws-sigv4` value names the region and ends in `bedrock`; the same `$AWS_REGION` variable appears in the host `bedrock.$AWS_REGION.amazonaws.com`. The `--user` option joins the access key ID and the secret access key with a colon. The example also sends the session token in an `x-amz-security-token` header.